An extra flag on an element chart can be cleared by the attorney during review, which makes it a two-way door. A missed gap is a one-way door: the case goes to trial with no proof of damages, the complaint is filed lacking plausibility on an element, or the MSJ (summary judgment motion) response is served with no evidence for a disputed element. On that reasoning, Anthropic's litigation-legal plugin leans its default toward the two-way door, meaning over-flagging, in the `/claim-chart` skill.